**A harmless-looking `grep` got denied under `auto`. I thought denials only happened to risky calls, so what did we trip?**

Look at the reason code before assuming risk. Under the `auto` permission policy in Claude Managed Agents, a denial can carry `high_risk`, but it can also look like this on the tool-use event:

```json
"evaluated_permission": "deny",
"evaluation": {
  "type": "auto",
  "evaluated_permission": { "type": "deny", "reason_code": "indeterminate" }
}
```

A `deny` with `indeterminate` means that the server reached no determination and did not hold the call for approval. That can happen, for example, because the organization is out of credits or at a spend limit, so those are worth checking. No approval is pending: a `user.tool_confirmation` for an event whose `evaluated_permission` is not `"ask"` is rejected with a 400.